A build plan that picks Next.js, PostgreSQL, ECS or another non-default technology should record which workflows or IAM policies would need adjusting. The reason is that the existing pipeline natively handles a particular set: React with Vite on the frontend (built into `dist/`), Lambda behind API Gateway on AWS, DynamoDB as the persistence layer, and infrastructure defined in CDK. This rule comes from `BUILD_PLAN_TEMPLATE.md` in Anthropic's archived repository riv2025-long-horizon-coding-agent-demo.